**A colleague told me the Reprise plugin for Claude has just one injection tool, for creating a dataset. True?**

That undercounts them. `injection_dataset_create` is on the Reprise plugin's Claude marketplace listing, but it is one of seven tools with the `injection_` prefix. By name they form three groups. The adapter tools are `injection_adapter_read` and `injection_adapter_write`. The capture tools are `injection_capture_analyze`, `injection_capture_build` and `injection_capture_inspect`. The dataset tools are `injection_dataset_add_sources` and `injection_dataset_create`. Reprise is a plugin for building product tours and live sales demos, and its listing says it injects demo data and captures screens to create interactive product demos.